"Check this for security problems" felt too vague to Rafael, who builds a web shop with two colleagues. He wanted Claude's pull request reviews to follow a named list of web vulnerability categories.

The security review example in the Claude Code Action solutions guide structures its prompt that way. Under the request for a comprehensive security review, it has this heading and ten items:

```
## OWASP Top 10 Analysis
- SQL Injection vulnerabilities
- Cross-Site Scripting (XSS)
- Broken Authentication
- Sensitive Data Exposure
- XML External Entities (XXE)
- Broken Access Control
- Security Misconfiguration
- Cross-Site Request Forgery (CSRF)
- Using Components with Known Vulnerabilities
- Insufficient Logging & Monitoring
```

The guide names "OWASP alignment" among the example's key configuration points, and it recommends being specific in prompts. Rafael pastes the block into the `prompt` input of `anthropics/claude-code-action@v1`, below the `REPO` and `PR NUMBER` lines.